`client.beta.sessions.create` takes four arguments in a Python GitHub setup for Claude Managed Agents. `agent` is the ID of an existing agent, `environment_id` selects the environment (the reusable container configuration), `vault_ids` attaches the vault with the GitHub MCP OAuth credential, and `resources` mounts the repository with its token and checkout.

```python
import os

session = client.beta.sessions.create(
    agent=agent.id,
    environment_id=env_id,
    vault_ids=[vault_id],
    resources=[{
        "type": "github_repository",
        "url": "https://github.com/owner/repo",
        "authorization_token": os.environ["GITHUB_TOKEN"],
        "checkout": {"type": "branch", "name": "main"},
    }],
)
```